**Late results and prompt injection exposure**

A late result is the second `tool_result` block that an application sends for an async tool call on the Claude Messages API, after first answering that call with `status: "running"`. It can land many messages after the call that requested it. That distance has a security cost: prompt injection, where planted text tries to steer Claude, has a better chance of making fabricated text pass as the tool's result.